A training coordinator at a logistics firm, Marcus, has been writing his own test questions to check whether new hires absorbed their study material on using Claude through Google Cloud. Drafting questions for every topic takes him hours.

The Claude Academy course "Claude with Google Cloud's Vertex AI" already includes checks of this kind. It has nine quizzes in total. Eight of them close the eight topic modules, one per module, with titles such as "Quiz on prompt evaluation" and "Quiz on tool use with Claude". The ninth is the "Final assessment quiz", which comes after the last topic module, Agents and workflows. The course outline then lists a completion badge at the very end. Marcus can have each new hire take a module's quiz after its lessons and finish with the final assessment.